An agency employee who wants Claude open next to a spreadsheet in Excel, a document in Word, or a slide deck in PowerPoint needs the Office add-in that places Claude in a pane alongside the file being edited. That add-in is called Claude for Microsoft 365. Agencies on Claude for Government get it through early access, and the way to ask for it is to contact the agency's Anthropic representative.